**Evaluation metrics for a Claude legal summarization prompt**

ROUGE scores, BLEU scores, contextual embedding similarity, LLM-based grading and human evaluation are the five candidate metrics to consider when testing a legal summarization prompt built on the Claude API. They belong inside an empirical evaluation that is based on the success criteria defined for the project. A prompt often needs testing and optimization before it is production ready, so summary quality should be assessed through a systematic process that mixes quantitative and qualitative methods. The results of that evaluation are what guide further prompt optimization.